**Q: My Windows laptop has an Arm chip, but I installed the x64 build of Claude Desktop way back. I assume it stays x64 forever unless I reinstall by hand?**

That assumption is out of date. The release notes for Claude Desktop v18.35363.2 (2026-12-04) reported a change for exactly this setup: from version 18.35363.0 on, the x64 version of Claude on Windows on Arm computers moved to the Arm version at its next update. The switch came through the update itself. The starting point was 18.35363.0, the build that many computers got before 18.35363.2, so an x64 install running 18.35363.0 or later on a Windows on Arm computer was set to become the Arm version the next time it updated.